**Estimating spend for a workflow built on uploaded files**

Consider a job on the Claude API that uploads a report, asks questions about it in Messages requests, lists stored files and deletes the report at the end. Only the Messages requests add file-related cost, because the report's content in them is billed as input tokens. The upload, the listing and the deletion are free, as are downloads and metadata lookups, since all of these are Files API operations.